Package-level `.claude/skills` folders, meaning ones placed inside a package subdirectory of a GitHub repository, are not discoverable by the skill scan that Claude Managed Agents (beta) runs at session start on a mounted repository. Their skills can still surface when the agent reads files under that subtree. A `skills/` directory located outside `.claude` is also undiscoverable. The scan, which applies to cloud sandboxes, looks at the `.claude/skills` directory at the repository root.